**Pull requests that touch many directories with their own policies**

In a repository with Claude Approvals policy files in subdirectories, a wide pull request pulls in every policy file found in a changed file's directory or any directory above it, with the root policy file left out of the tally. Keep that group to 64 files and at most 1 MiB combined. Dividing the change by directory helps, as does having fewer or smaller policy files. Beyond either limit, the check can turn to **Action required** and read **Too many policy files apply; split the change** or **Policy files too large; split the change**.